**Who the Prior Auth Review sample skill is for**

The Prior Auth Review sample skill for Claude is designed for payer clinical reviewers. It targets reviewers who need to significantly reduce the time to initial recommendation and who want to do so without writing code from scratch. The skill digests prior authorization request packets and runs initial checks, which a human reviewer then verifies.